Timing software for swim meets has grown into separate directories for heats, relays, scoreboards and shared utilities. When results post slowly, the club's developer types "Review my helper file" to Claude, forgetting that the phrase could describe files in several of those places.

Claude reads and edits the project through the text editor tool (`str_replace_based_edit_tool`, type `text_editor_20250728` for Claude 4 and later models), whose commands carry a `path` for the application to act on. When a task spans multiple files, or files in different directories, the prompt should spell out file paths clearly. The improved request gives directory and file name together:

```python
messages=[
    {
        "role": "user",
        "content": "Can you check my utils/helpers.py file for any performance issues?",
    }
]
```

That Python `messages` value points at one file, `utils/helpers.py`, and says what to look for in it.